**Briefing: the Godot Game Design plugin**

Godot Game Design is a plugin listed in the Claude marketplace, at claude.com/marketplace/plugins/godot-game-design. Its listing sums up the offer in one sentence: "Describe a game and get it finished in Godot: a Windows program, an Android app or a web page you can send to friends." The input, by that account, is a description of a game. The output is a finished game built in Godot, delivered in one of three forms, one for Windows, one for Android and one for the web.

Two components make up the plugin. The first is Pagespool Game Builder for Godot, which connects to api.pagespool.com. The second is named godot-game-design, and the listing describes it by the occasions on which it should be used.

Those occasions reach beyond building a whole game. According to the listing, godot-game-design is for use when someone:

- wants a game, a mechanic or a script made with Godot or GDScript;
- asks how to do something in a Godot project, or how to fix something in one;
- pastes GDScript or a Godot error.

The listing extends these cases to work that involves C# or an add-on, so the component is not described as being limited to GDScript. Its stated range runs from a complete game down to a single pasted error.